Once a Model Context Protocol (MCP) server has created a task, meaning work whose state and result can be fetched later by ID, the client needs to learn that polling can start. Two routes were weighed: put task metadata in a synchronous reply to the initial request, as proposal #1391 did by changing response semantics, or send a separate message. SEP-1686, created on 2025-10-20 and now a historical record, took the second route and made the message mandatory for any server that creates tasks. That message is the `notifications/tasks/created` notification.